**"Only Use Data That Exists" in tres-erp-rule-suggestions**

The tres-erp-rule-suggestions skill of the TRES Finance plugin fetches an organization's data into text files and requires every ERP rule to draw on them. `asset_class` names must come from the verified list in `transaction_profile.txt`, spelled exactly. Account UUIDs must come from `chart_of_accounts.txt`, and wallet identifiers must come from `wallets.txt`. Tags must be taken from the tags section; when no tags exist, tag-based rules are not created.